**Custom request headers in Inference hooks**

**Custom request headers** is a control in the Inference hooks endpoint dialog box for Claude Enterprise organizations. It accepts up to 16 static headers, which accompany every verdict request so that the AI security server can authenticate the caller. Values are stored encrypted and never shown again, and only the header names appear after saving. Because the values are write-only, any change to the headers can be saved only by re-entering every value.